To find out from Terraform which Slack channels and Slack workspaces a Bundle is attached to, you read the Bundle's list of Bundle Targets. Each Bundle Target records one such attachment, to a channel or to a workspace. The Anthropic Terraform provider (source address `anthropics/anthropic`, in public beta and subject to breaking changes) exposes this list through the data source named `anthropic_beta_claude_tag_bundle_targets`.

```hcl
data "anthropic_beta_claude_tag_bundle_targets" "attachments" {
  bundle_id = "capp_..."
}
```